"Is the call happening, and is it worth my hour?" A product manager at a developer-tools startup has been messaging a colleague this question every week, because she only wants to attend when the topic touches her team's agent product.

She can answer it herself. The Skills Over MCP Working Group, which defines how agent skills (rich, structured instructions for agent workflows) are discovered, distributed and consumed through the Model Context Protocol (MCP), publishes its meetings at meet.modelcontextprotocol.io. Agendas are posted in advance, as MCP meeting policy requires. Her routine becomes simple: open https://meet.modelcontextprotocol.io to find the group's Working Session, which is held weekly on Tuesdays for 60 minutes, then read the agenda ahead of time and decide whether to join.